An organization whose members use an internal plugin or skill on claude.ai may want to see how widely it has been adopted and how active it is. Skills here are instructions that teach Claude a workflow, and plugins are packages that can bundle them with connectors, commands and agents. For either one used within the organization on claude.ai, the adoption and activity numbers appear on the plugin's page in claude.ai.